# Worked Example: The tinyshop Demo of the Pull Request Review Crew

The pull request review crew in anthropics/claude-quickstarts ships with a demo shop, `tinyshop/`, and a pull request that adds a button to quote postage. That change hides a bug that its own tests all miss. Running `python demo.py` copies the shop with the pull request, runs the crew and prints the comment it would post.

Five Claude agents handle the change in turn: a bug hunter finds bugs, a verifier proves each with a failing test that the crew's code runs, a skeptic scores whether a fix is worthwhile, a patcher makes the fix, and a reviewer attempts to break it. In the authors' run, the comment included this line:

```text
**Review crew:** 5 findings: 4 proven by a failing test, 3 fixed, 2 set aside (every fix together: `fixes/together.patch`).
```

The demo names a folder, and `report.json` in that folder lists every finding with the reason it stood or did not. Passing the folder back shows how the crew handles a second push to the same pull request:

```bash
python demo.py --later FOLDER
```

Either command accepts `--setup`, with values such as `cheap` or `thorough`.

The authors' demo run lasted about 14 minutes and cost $0.68 plus $0.40 for Claude Code's own classifier, which checks commands in auto mode. Their benchmark runs used dontAsk mode instead, and a single auto mode run of the default setup matched those results. There, the classifier added about $0.74 a pull request where Claude Code runs it itself; where the server does the check, it is free.